Nadia has worked at the insurer for fifteen years and has been added to a great many directory groups along the way. She signs in to Claude Code without trouble, but every request afterwards fails with a `431` error. A new hire beside her has no such problem.

The difference comes from how Claude apps gateway sessions carry identity. The session token travels in the `Authorization` header of every request, and it lists the developer's groups from the identity provider. For someone in many groups, the request headers can total more than the gateway accepts, so each request from that session fails even though sign-in succeeded.

An administrator handling Nadia's ticket should treat it as a case of request headers that are too large after sign-in, and work out which header size limit applies before changing anything.